Labels like `[ref_2]` and `[ref_3]` let a model such as `claude-opus-5-6` target a page element without first spotting it in a screenshot. They arrive in tool result text, one for each element, as in `link "Getting started" [ref_2]` or `textbox "Search docs" [ref_3]`. In its next turn, the model can click `ref_2` directly. Within Claude Platform's browser use tool, the member tool that yields this referenced text is `read_page`:

```json
{
  "type": "tool_use",
  "id": "toolu_01UvHU5cDyTZ2vXKf5wCkPqR",
  "name": "read_page",
  "toolset_name": "browser",
  "input": { "filter": "interactive" }
}
```